**Questions and answers about INC-2007.md in Anthropic's On-Call Kit**

*What is the On-Call Kit?*
It is the anthropics/oncall-kit repository on GitHub, which holds playbooks, templates and a guided setup for running a CI on-call with Claude. When an alert fires, Claude investigates and posts a first-pass diagnosis, and a human decides what to do. The kit is an unmaintained reference implementation.

*Does INC-2007 describe a real outage?*
No. The file `test-fixtures/corpus/threads/INC-2007.md` is a test fixture labeled as fictional. It is written as a chat thread in which a made-up engineer named Priya Shah handles a `ci-flaky-test` alert on 2026-06-06.

*Which evidence does the engineer gather before naming a cause?*
Three kinds appear. The first is a metric: failures grouped by pipeline with `sum(ci.test.failures) by (pipeline)`, covering 6 hours and set against the day before. Recent change history comes second, meaning the releases feed plus anything merged to `ci/` paths within the last 2 hours. The third is a single failure log from the log store, read in full instead of through its summary.

*How is the problem diagnosed and fixed?*
The invented engineer attributes the alert to a cluster of flaky failures on one runner class. Her fix is a skip together with a capacity note.

*When is the incident closed?*
The final message, stamped +19m, reads "metrics back to baseline. resolving." Resolution follows the metrics' recovery, not merely the application of the fix.

*Does the thread name any monitoring vendor?*
It does not; it speaks of "the log store". The kit's skills, which are markdown instruction files telling Claude how to do one job, likewise refer to capabilities such as the log store or metrics source, and a generated `STACK.md` maps each capability to a connected tool.